**Q: I write both client proposals and grant applications. How do the connector needs of those two skills compare in Anthropic's Small Business plugin?**

They share one requirement. Both `proposal-builder` and `grant-rfp-writer` need Google Drive or Microsoft 365 for their connected path.

The optional connectors differ. `proposal-builder` can use Apollo, Atlassian, Canva, DocuSign, Notion, Trello and Zoom. It can also use a ledger (an accounting tool such as QuickBooks or Xero) or a payments connector (PayPal, Square or Stripe) for pricing history and the deposit invoice. `grant-rfp-writer` has a shorter list: DocuSign, Calendar and Trello.

Each also runs with no connectors. `proposal-builder` takes uploads and produces a DOCX or PDF, while `grant-rfp-writer` works from uploaded documents plus web search.